Two messages reach the developer of a warehouse shift-scheduling assistant within a minute: a grocer on AWS and a bookseller on Google Cloud have both run their bucket setup. The developer wants to finish both connections before lunch.

For Enterprise Frontier Safeguards (EFS) on Claude Platform, the customer's confirmation is the signal for the vendor's final connection step. In the Claude Console, that step is clicking **Test setup**. With the Admin API, it is activating the bucket in the same way as the vendor's own.

Timing depends on the cloud. The grocer's Amazon S3 bucket can be tested or activated straight after the confirmation. The bookseller's Google Cloud Storage bucket needs a 10-minute wait first, so that the grants take effect. The developer handles the grocer now and returns to the bookseller once the 10 minutes have passed.